Before writing any application code, a student on a cloud internship wants one command she can paste into a shell to confirm that she can see her team's agent sessions in AWS.

List Sessions, a beta endpoint for Managed Agents on Amazon Bedrock, can be called with curl alone. She first sets four environment variables: `AWS_REGION`, `AWS_ACCESS_KEY_ID`, `AWS_SECRET_ACCESS_KEY` and `AWS_SESSION_TOKEN`. Then she runs:

```bash
curl https://bedrock.$AWS_REGION.amazonaws.com/anthropic/v1/sessions \
    -H 'anthropic-version: 2026-10-21' \
    -H 'anthropic-beta: managed-agents-2026-04-01' \
    --aws-sigv4 "aws:amz:$AWS_REGION:bedrock" \
    --user "$AWS_ACCESS_KEY_ID:$AWS_SECRET_ACCESS_KEY" \
    -H "x-amz-security-token: $AWS_SESSION_TOKEN"
```

The command names the API version and the beta, signs the request with AWS Signature Version 4 for the `bedrock` service, and supplies the session token. A 200 response returns JSON with the sessions in `data`, newest first and without archived ones by default.